**Why a subagent's result may show a note instead of its report**

An app built on the TypeScript Agent SDK may find only a brief hand-back note where it expected a finished subagent's report. This happens when the report travels through a `SubagentHandback` tool call. Under auto mode on Claude Code v2.1.271 or later, that route applies to every subagent producing a `completed` result, forks excepted, and Claude gets the report in a separate message from the subagent. For other subagents, the `completed` result's `content` is the report itself. Either way, display from the `Agent` tool's `tool_use_result`, typed `AgentOutput`, instead of parsing `tool_result` text.